**Q: Quick one. I remember `withOptions` and per-endpoint base URLs being one update to the TypeScript client. Correct?**

Those were two updates, about six weeks apart. The Anthropic TypeScript SDK client gained the `withOptions` helper in version 0.50.0 on 2025-05-09. Support for endpoint-specific base URLs was added in version 0.55.0 on 2025-06-24.

Releases 0.50.0 through 0.54.0 therefore include `withOptions` but predate endpoint-specific base URLs. If your code uses only the helper, 0.50.0 is the release that introduced it. If it also depends on base URLs that are specific to an endpoint, 0.55.0 is the first version of the client that had both features.